Claude for Government Desktop is Anthropic's desktop application for government agencies. On July 7, 2026, Anthropic announced that Claude Code and Claude Cowork were available in it in public beta. It is built on the same application that Anthropic's commercial customers use, and it is delivered through a FedRAMP High authorized environment. FedRAMP is the US government's authorization program for cloud services.